**Sandbox auto-allow and dangerous removals in Claude Code**

Sandbox auto-allow in Claude Code received a security change in version 2.1.116, released April 20, 2026. It stopped bypassing the dangerous-path safety check for `rm` and `rmdir` commands that target `/`, `$HOME` or other critical system directories. After the change, such removal commands went through the safety check even with sandbox auto-allow in effect.